Hugo's project-tracking agent reaches the team's ticket system through an MCP server. He supplied the server and its credentials on one call only, and after that call was resumed by the tool loop, the request with the tool results went out without them.

On a message thread (beta) in the Anthropic TypeScript SDK, a tool runner that resumes a call sends the tool results without that call's values. Anyone who uses `thread.toolRunner()`, or who might resume a reply by hand, should set credentials and MCP servers on the thread itself, when calling `client.beta.messages.thread(...)`, rather than per call.

For values that Hugo still passes per call, he passes them again in four situations: after any failed call, after a broken stream, when he passes a resumption token, and when he disables resumption.